Looking at two weeks of downtime, a reliability engineer sees the line stop on Wednesday and resume on Thursday. He asks whether the plant had a perfect day or whether the chart is broken.

The break doesn't mean zero downtime, and the chart is working as designed. In the Trend panel of the morning-plant-pulse dashboard, from Anthropic's Claude for Manufacturing plugin, a gap is drawn as a gap. Three conditions break the line: a day with no stored record, a record with `data_complete: false`, or a null metric. Such a day is never plotted as zero, and the line is never interpolated across it.

To learn which case applies, he reads the table under the chart. The cell for that day says *not computed* or *no run for this day*, together with the reason taken from the record's `gaps`.